**We're expanding from the Claude API to Claude Platform on AWS. Both accounts belong to our company, so the existing user profile IDs carry over, I assume?**

Owning both isn't enough. A user profile, the `uprof_` record for one end customer, is created in a specific organization. Outside Microsoft Foundry, the ID check can fail when the request and the user profile come from different organizations, even if both organizations are yours. One on the Claude API and one on Claude Platform on AWS is exactly that case, and the request would get a `400` error of type `invalid_request_error`.

Your Anthropic account team can have one organization share its user profiles with the other. Ask them before you route customer traffic through the AWS organization.